**`created_at` and `archived_at` on a project tag key**

`created_at` and `archived_at` are the timestamp fields of `BetaProjectTagKey`, the project tag key object in the Claude Admin API for project tags, which is in beta for eligible Claude Enterprise organizations. `created_at` is a string holding the RFC 3339 datetime at which the tag key was created, such as `2019-12-27T18:11:19.117Z`. `archived_at` holds the RFC 3339 datetime at which the tag key was archived, and it is `null` while the key is active.